During a call with a department head, Ravi, a systems administrator at a Claude Enterprise nonprofit, needs to check who a company-owned add-on is intended for. He has a terminal open and no script written.

One curl command against the Plugins API's List Plugin Installation Settings endpoint is enough:

```bash
curl https://api.anthropic.com/v1/organizations/plugins/$PLUGIN_ID/installation_settings \
    -H 'anthropic-version: 2026-10-21' \
    -H "Authorization: Bearer $ANTHROPIC_API_KEY"
```

`$PLUGIN_ID` holds the Plugin's ID, which starts with `plugin_`. `$ANTHROPIC_API_KEY` holds an accepted credential, such as an Admin API key with the `read:plugins` or `read:org_audit` scope, sent as a bearer token. The `anthropic-version` header is needed here because the command sends no beta header. A 200 response returns the settings in `data`, most recently created first, along with `next_page`.